With a poster due, a graduate student has finished adapting a pre-trained model to his cells and now needs a plot that shows how those cells group by type and by batch.

The last step of Workflow 1 in `scarches_mapping.md`, the scArches reference in the scvi-tools skill of Anthropic's bio-research plugin, produces it. After fine-tuning, `query_model.get_latent_representation()` embeds the query cells (his new data) in the same latent space as the reference. The workflow stores the result in `adata_query.obsm["X_scVI"]` and visualizes it with scanpy, imported as `sc`:

```python
adata_query.obsm["X_scVI"] = query_model.get_latent_representation()

sc.pp.neighbors(adata_query, use_rep="X_scVI")
sc.tl.umap(adata_query)
sc.pl.umap(adata_query, color=['cell_type', 'batch'])
```

The argument `use_rep="X_scVI"` points the neighbor calculation at the stored embedding. `sc.tl.umap` then computes the UMAP, and `sc.pl.umap` draws it colored by `cell_type` and `batch`.